# Design note: how Claude Code's MCP handling changed on March 26, 2026

MCP (Model Context Protocol) servers give Claude Code additional tools. Versions 2.1.84 and 2.1.85, both released March 26, 2026, changed four things that matter to people who build or configure those servers.

## One header script for many servers

A `headersHelper` is a script attached to an MCP server's configuration to supply its headers. Version 2.1.85 added two environment variables for these scripts, `CLAUDE_CODE_MCP_SERVER_NAME` and `CLAUDE_CODE_MCP_SERVER_URL`, so that a single helper could serve multiple servers. The script can branch on either value:

```bash
case "$CLAUDE_CODE_MCP_SERVER_NAME" in
  tickets) token="$TICKETS_TOKEN" ;;
  wiki)    token="$WIKI_TOKEN" ;;
esac
```

The server names and token variables here are examples, and the snippet shows only the branching step.

## Finding the authorization server

Also in 2.1.85, MCP OAuth began following RFC 9728 Protected Resource Metadata discovery to locate the authorization server.

## A ceiling on descriptive text

Servers generated from OpenAPI definitions could bloat the context with long text. Version 2.1.84 capped both MCP tool descriptions and server instructions at 2KB. A server author who writes for Claude Code therefore has reason to keep each description within that size.

## One copy of each server

A server can be configured locally and can also arrive as a claude.ai connector. Version 2.1.84 started deduplicating servers set up in both places, and the local configuration wins. For a server defined twice, edits to the local definition are the ones that take effect.